# Troubleshooting: a workflow stopped working after a connector change in Claude Enterprise

**Symptom.** Members report that Claude can no longer update wiki pages, or that a connector (Claude's link to another application) has disappeared for their group.

**Likely cause.** Connector access was narrowed. Revoking write access or removing a connector breaks whatever workflows members had built on it. The opposite move has no such effect, since widening access costs members nothing.

**Where to look.** Open Organization settings. The connectors that were added and the scoping for each group live there, with the groups and their role assignments. Three gates must all be open before Claude can reach a connector's data:

1. **Organization gate:** if it is closed, nobody sees the connector, whatever their role.
2. **Role gate:** if it is closed, other groups have the connector and this member's group does not.
3. **Member gate:** if it is closed, the connector is granted but unusable until the member connects their own account.

An Owner or Primary Owner sets the first two. The third belongs to the member by default. If your organization uses enterprise-managed authorization (EMA), which provisions access through your identity provider, you set up the member gate centrally in Organization settings too. EMA works only for connectors whose provider has built support for it.

When members can still read but not write, check whether the connector's write and delete tools are now Blocked.

**Fix.** If the change was a mistake, reverse it. Connector settings are freely reversible: the list of connectors, each group's scoping and the read-only versus read-write choice can all be moved again. If the change was intended, tell the affected members what changed.

**Prevention.** Handle narrowing with care, and announce every access change so that members are aware of it.